**Q: A colleague told me to "go to the Verification Portal" for EFS. What is that, and should I do anything first?**

The Verification Portal is Anthropic's site for applying to programs. You apply there for Enterprise Frontier Safeguards (EFS, in beta) if you use Claude Platform, Claude Platform on AWS or Claude Models on Google Cloud (Anthropic managed).

Before applying, check the limits of what you're asking for. The portal can accept an application from an organization that can't use what it applied for, so an accepted submission doesn't prove eligibility. As one example of such a limit, an organization with HIPAA readiness turned on can't get EFS. Go through the limits first, then start the application.